**.csv and .md files in the Claude API**

Both .csv and .md files are already plain text, which leaves two options. One is to read the file and include its contents directly as text in a Messages API message. The other is to upload it through the Files API with an explicit `text/plain` content type, after which a `document` block can reference it by `file_id`. In the Python SDK's upload call, the content type is the third item of the `file` tuple:

```python
uploaded = client.files.upload(
    file=("notes.md", open("/path/to/notes.md", "rb"), "text/plain"),
)
file_id = uploaded.id
```